# Pairing Session: "Doesn't the File Belong to the Conversation?"

*Two engineers are adding photo attachments to a chat application built on Claude.*

**Dana:** We upload the photo with Anthropic's Files API, get back a `file_id`, and use it in this chat. I assumed the ID stops working outside that conversation.

**Wen:** It has no link to the conversation. Files aren't scoped to an end user, a conversation or a session. The boundary is the workspace, and any API key with access to that workspace can access every file in it.

**Dana:** Our backend uses one key for all chats.

**Wen:** Then that key reaches everybody's photos. That's why I want to remove the form field in which the client posts a `file_id`. If an end user, or any untrusted source, can name the ID, one user can read what another user uploaded.

**Dana:** How does the backend know which photo to send?

**Wen:** It looks that up itself. File IDs stay server-side references, and our application stores the mapping between users and their files.

**Dana:** After the lookup, where does the ID go?

**Wen:** With the Messages API, into a `document`, `image` or `container_upload` block. A photo takes `image`:

```json
{
  "type": "image",
  "source": {
    "type": "file",
    "file_id": "file_011CPMxVD3fHLUhvTqtsQA5w"
  }
}
```

**Dana:** We may move this feature to Managed Agents, which has sessions.

**Wen:** The delivery changes. You would mount files in the session's sandbox, or refer to a `file_id` in a `user.message` event. The uploaded file is still scoped to the workspace and not to the session, so the ownership check stays in our code.